**Is `metadata` nested inside `external_user_details` on a Claude user profile?** I put my plan tag in there next to `country` and now I doubt the structure.

**Answer:** No, `metadata` is its own top-level object. In a `POST /v1/user_profiles` body, `external_user_details` describes the end customer that the user profile represents, and `metadata` sits beside it:

```json
{
  "external_user_details": {
    "entity_type": "individual",
    "country": "ES",
    "reference_id": "user-4821",
    "onboarded_at": "2026-03-15T10:00:00Z",
    "account_status": "active",
    "email_hash": "8fac453d04351152e705c17d1ce2a0f079400e2a0edf662e97d803427fd608c9"
  },
  "metadata": {
    "plan": "pro"
  }
}
```

Move your plan tag out to the top-level `metadata` object, as `{"plan": "pro"}` appears here. All of these fields are optional, so you can send only the ones you want.